**The `advisor_called` flag**

`advisor_called` is a client-side Boolean in Anthropic's Python agent loop for the advisor tool, a beta Messages API feature through which an executor model consults a stronger advisor model. It starts as `False` and becomes `True` once any response contains a `server_tool_use` block named `advisor`. Because each update is combined with the previous value using `or`, the flag persists across turns.

```python
advisor_called = False
# after each response:
advisor_called = advisor_called or any(
    block.type == "server_tool_use" and block.name == "advisor"
    for block in response.content
)
```